**Q: I want students to divide up a number line themselves. With the `k12-lesson-plan-creation` skill, I assume I just leave out the ticks setting to get an unmarked line?**

Leaving it out does something different. The `number_line` block in the skill's `lesson.json` (anthropics/k12-teacher-skills) draws a line from `min`, `max`, `ticks` and optional `marks`. When `ticks` is omitted, it defaults to 10 evenly spaced segments. For a line that students partition themselves, set `ticks: 0`, which draws a bare line with only the `min` and `max` end labels and no tick marks:

```json
{"type": "number_line", "min": 0, "max": 1, "ticks": 0}
```